**Branch B and Branch C of the `smb-onboard` Example Compared**

Two scenarios in `happy-path.md`, an example file for the `smb-onboard` skill in Anthropic's Small Business plugin, deal with owners whose software has no built-in connector. Each has its own pass criteria, the checklist that Claude's onboarding conversation should meet.

| | Branch B | Branch C |
|---|---|---|
| Situation | The owner uses an unsupported tool | The tool has no native connector but connects through Zapier |
| Sample owner | Dev, freelance design studio | Priya, HVAC repair company |
| Main headache | Customer follow-up | Scheduling |
| Tool | Pipedrive | ServiceTrade |
| Phrase that names the function | "a CRM and your inbox" | "your field-service tool" |
| Owner's choice | CSV export for now | Zapier connection |

Both branches open with the same discipline: Claude describes the job that a tool does instead of naming a platform. Branch B adds that Claude must ask what the owner uses and must not bring up a CRM vendor unprompted. Branch C words it as naming the function rather than guessing at the platform.

They differ in what the offer must contain. Under Branch B, Claude lays out a Zapier connection and a CSV fallback, gives a one-line trade-off for each, and makes no pitch for a competing tool. Under Branch C, the criteria ask for honesty about time: Claude names the setup time before the Zapier connection starts, which is "twenty minutes" in the sample. That scenario is fictional, and it presents ServiceTrade as having no native connector but being on Zapier, where connecting it lets open work orders show up in the owner's morning brief.